`headersHelper` is a field in a Claude Code plugin's Model Context Protocol (MCP) server entry that points to a script, for tokens that change or expire. The plugin-dev toolkit's mcp-integration authentication reference shows it with a placeholder URL:

```json
{
  "api": {
    "type": "sse",
    "url": "https://api.example.com",
    "headersHelper": "${CLAUDE_PLUGIN_ROOT}/scripts/get-headers.sh"
  }
}
```

The script fetches a fresh token and outputs the headers as a JSON object, in the example an `Authorization` header of `Bearer $TOKEN` and an `X-Timestamp` made with `date -Iseconds`.